**Q: Where do interim and subgroup analyses go in the NIH/FDA template that Anthropic's clinical-trial-protocol skill uses?**

Both belong under Section 9.4, Statistical Analyses, which sits within Section 9, Statistical Considerations. Planned Interim Analyses is 9.4.6 and Sub-Group Analyses is 9.4.7. Section 9.4 has nine subsections in all:

- 9.4.1 General Approach
- 9.4.2 Analysis of the Primary Efficacy Endpoint(s)
- 9.4.3 Analysis of the Secondary Endpoint(s)
- 9.4.4 Safety Analyses
- 9.4.5 Baseline Descriptive Statistics
- 9.4.6 Planned Interim Analyses
- 9.4.7 Sub-Group Analyses
- 9.4.8 Tabulation of Individual participant Data
- 9.4.9 Exploratory Analyses

Statistical hypotheses, sample size determination and populations for analyses come earlier, as Sections 9.1, 9.2 and 9.3.